**Q: Once my batch finishes, can I pair the first result with my first request, the second with the second, and so on?**

No. Results from the Claude API's Message Batches API are not guaranteed to be in the same order as the requests. Match them with `custom_id`, the developer-provided ID you gave each request when creating the batch, such as `"my-custom-id-1"`. It must be unique within the batch.

The results are in a `.jsonl` file, and the `MessageBatch` object's `results_url` field holds its URL. That field is a string or null and is specified only once processing ends. An example value:

```
https://api.anthropic.com/v1/messages/batches/msgbatch_013Zva2CMHLNnXjNJJKqJ2EF/results
```